Building a working web application through conversation, rather than by writing and deploying code by hand, is the purpose behind Lazy AI. To make that possible for a broad audience, including those with limited technical skills, the hard parts had to be automated, among them code generation and cloud deployment. Lazy AI uses Anthropic's Claude in its platform to lower this barrier to entry, so simple conversational prompts can produce functional web apps.